The light-mode design tokens of the Claude for Manufacturing artifact style, defined as CSS custom properties in `shared/artifact-style.md`, include six base colors. `--ink` is the primary text color, `--paper` is the page background, `--paper-raised` is for card surfaces, `--line` is for hairline borders and rules, `--accent` is the primary accent, and `--accent-soft` is a tint for pills and highlights.

```css
:root {
  --ink: #1A1D21;          /* primary text, graphite */
  --paper: #F2F3F5;        /* page background, cool grey */
  --paper-raised: #FFFFFF; /* card surfaces sitting on --paper */
  --line: #D6D9DD;         /* hairline borders and rules */
  --accent: #1F5C8B;       /* primary accent, drawing blue */
  --accent-soft: #E4EDF4;  /* accent tint for pills and highlights */
}
```